A publishing tool summarizes long manuscripts on Claude Opus 4.5. Over time its developer hard-coded a cap on how much text goes into each request and built a spreadsheet that forecasts monthly spend. Both rest on token counts measured on that model, tokens being the units in which text is counted and priced.

Those numbers need revisiting before a move to Claude Opus 5.6. Coming from Claude Opus 4.6, Opus 4.5 or Opus 4.1, the same text can take more tokens on Claude Opus 5.6, so limits and estimates should allow for higher counts.

Claude Opus 5.6 costs less per token than each of those three models, but the forecast has to combine that lower price with the possibly larger count. The developer should run sample manuscripts on `claude-opus-5-6` through the Messages API, then update the cap and the spreadsheet.